Skills, plugins and custom MCPs are the ways Anthropic's product overview says users can make Claude their own. A user can teach Claude new skills, record them and share them with a team. Plugins from the marketplace extend what Claude can do. Those who want something bespoke can build their own plugins and MCPs, including local desktop extensions.